**Q: New to async Python here. With `anthropic` 1.x, do I write `await raw.status_code` and `await raw.headers` too, given that `parse()` needs an await?**

No. On a `.with_raw_response` result, awaiting applies to method calls that read the body. The following members are plain attributes that did not change between 0.x and 1.x, and you never await them, even on an `AsyncAPIResponse`: `.headers`, `.status_code`, `.url`, `.request_id`, `.retries_taken`, `.http_response` and `.elapsed`.

```python
raw = await client.messages.with_raw_response.create(...)
print(raw.status_code, raw.request_id)  # plain attributes
message = await raw.parse()             # coroutine
```

Existing lines that read those attributes carry over as written, on the sync `APIResponse` as well.